Mei supports a data team with a mix of Mac, Linux and Windows machines. After she limited Claude to the project folders, a shell command that wrote elsewhere was refused on a Mac, yet a similar command succeeded on Windows.

The difference comes from how `allowedWorkspaceFolders`, the folder list in Claude Desktop on 3P (third-party), treats shell commands in Code sessions. Setting the key turns on Claude Code's sandbox on macOS, and on Linux and WSL2 where the programs bubblewrap and socat work. On those systems most writes outside the list are refused, but most reads are not. Everywhere else, Windows included, only Claude's file tools follow the list.

Mei should check one more thing on each device: Claude Code's own managed settings usually win over the Desktop key unless they set `parentSettingsBehavior: merge`.